A clinical fellow has just installed a plugin for a brand-new consumer protection clinic and goes straight to adjusting its settings. Claude tells her that there is nothing to adjust yet.

This is the intended behavior of `/legal-clinic:customize`, a skill in the legal-clinic plugin from Anthropic's anthropics/claude-for-legal repository. Its first step is to read the clinic profile from this file:

```
~/.claude/plugins/config/claude-for-legal/legal-clinic/CLAUDE.md
```

If the config does not exist, or still contains `[PLACEHOLDER]` values, the skill tells Claude to say: "You haven't run setup yet. Run `/legal-clinic:cold-start-interview` first — customize is for adjusting a profile you already have." The fellow therefore runs the cold-start interview, which is the plugin's setup, and comes back to customize once a filled-in profile exists.